A QA engineer named Tomás writes an automated test that starts a Zoom recording, stops it after two seconds, and checks for a file. The test fails every time, and nothing ever appears.

The cause is duration. The known-limitations reference in the Zoom plugin, a partner-built plugin in Anthropic's knowledge-work-plugins repository, states: "Recordings shorter than 3-5 seconds will NOT be saved." A two-second capture falls below that range, so Zoom keeps nothing.

Switching the storage type would not rescue the test, because the rule applies to cloud recordings and equally to local recordings made through the SDK. For very short sessions, the reference's advice is to make sure the recording runs for at least 5 seconds. Tomás changes his test to wait 5 seconds or longer before stopping.